Donating to a charity happens on that charity's website, not in a Claude conversation. Claude can help with the earlier stage by finding organizations, describing their programs, and supplying direct links to their sites, but the gift itself is made by visiting the nonprofit directly. This research-only limit applies to the Benevity connector, available on paid Claude plans.